**`PreToolUseHookInput` in the Python Agent SDK**

`PreToolUseHookInput` is the data that a hook callback receives for `PreToolUse` events, which the Python Agent SDK (`claude-agent-sdk`) calls before tool execution. `tool_name` is a `str` naming the tool about to be executed. `tool_input` is a `dict[str, Any]` of input parameters for the tool. `tool_use_id` is a `str` that uniquely identifies this tool use.

```python
class PreToolUseHookInput(BaseHookInput):
    hook_event_name: Literal["PreToolUse"]
    tool_name: str
    tool_input: dict[str, Any]
    tool_use_id: str
    agent_id: NotRequired[str]
    agent_type: NotRequired[str]
```